A warehouse inventory system in Java already calls Claude through the `anthropic-java` library. Its owners now want those calls governed by AWS IAM, and a developer searches for a dedicated AWS client class to swap in.

With Claude Platform on AWS, the Anthropic-operated access route through AWS infrastructure, Java code keeps the `AnthropicOkHttpClient` builder and hands it an AWS backend. The project adds the dependency `com.anthropic:anthropic-java-aws` beside `anthropic-java`, and the two must be at the same version. The backend class is imported first:

```java
import com.anthropic.aws.backends.AwsBackend;
```

The client is then built with this expression:

```java
AnthropicOkHttpClient.builder().backend(AwsBackend.fromEnv()).build()
```

For this environment-based setup, the inventory system sets `AWS_REGION` to its region and `ANTHROPIC_AWS_WORKSPACE_ID` to its Claude workspace ID, since neither has a default. The resulting client is used as the regular one is, with bare model IDs such as `claude-opus-5-6`.